**Every turn costs a 404 and a full upload**

Logs from an agent on Claude's message threads (beta) may show a repeating pattern: a continue request fails with `thread_not_found`, the SDK thread helper resends the whole conversation in a create request, and the next continue request fails the same way. One possible cause is a conversation that the API can't store. The helper repeats this cycle unless it was created with one setting, under which it gives up `thread` once the first continue after a replay is not found again. That setting is `unsupported_request_behavior` with the value `continue_unthreaded`.